A systems administrator is asked by her manager what kinds of trouble an agent security plugin claims to catch, and how many checks it carries. The manager has three fears in mind: a destructive command, a key smuggled out of the company, and a bad move with funds on a blockchain.

For GoPlus AgentGuard, an AI-agent security framework in the Claude plugin marketplace, the listing gives a direct answer: "20+ detection rules cover dangerous commands, secret exfiltration, and risky on-chain actions." The three categories correspond to the manager's three fears. Secret exfiltration means secrets being taken out, and on-chain actions are those carried out on a blockchain. The count is stated as 20+ with no exact number, and the individual rules are not named in the listing. She should report the figure as the listing's own claim.